A logistics company's dispatcher types follow-up instructions into an internal web tool, and Mateo, the developer behind it, has to deliver them to an agent conversation that already exists. So far he has been assembling raw HTTP requests by hand and is unsure he has the right path.

The Anthropic TypeScript SDK has a method for this in beta Managed Agents. Input reaches a session as events, and `client.beta.sessions.events.send` delivers them. The first argument is the ID of the target session, and the second is the params object:

```ts
client.beta.sessions.events.send(sessionID, { ...params });
// POST /v1/sessions/{session_id}/events
// returns BetaManagedAgentsSendSessionEvents
```

The method issues a POST to /v1/sessions/{session_id}/events, so Mateo can drop his hand-built URL. The result is typed as `BetaManagedAgentsSendSessionEvents`, which is the type name he uses when annotating the response in his own code.